A machine learning engineer had Claude Code launch a heavy preprocessing script in the background, and soon afterward everything crashed. He wanted to pick the conversation up again but worried about a loop: Claude sees an unfinished job, starts the same script, and the crash repeats. His precaution was to open each resumed session with a warning not to rerun anything.

Resuming after a crash was improved in Claude Code 2.1.359, released on January 5, 2027. A background command is one that keeps running while Claude goes on with other work. Since that release, Claude checks whether a background command caused the crash before it runs that command again. When the engineer resumes, the check comes ahead of any rerun of his preprocessing script. `claude --version` shows which release he is on.